Science explainers for ten-year-olds are the output of a Claude-based classroom tool. Out of curiosity, its developer hacks together a reading-difficulty check on her laptop, and it shows that the eval's top scorer writes the hardest sentences. She now favors the runner-up.

Under the `/claude-api hillclimb` workflow, that switch has to wait, because a number living only in a scratch script may not choose the winning variant. Once a new metric changes the pick, the recommendation pauses until the metric is on the record:

1. Add it to the runner's grader, so every result row carries it.
2. Declare it under `metrics` in `_state.json`.
3. Re-grade the variants already run.
4. Rebuild the report and the status table.

The recommendation comes after those steps, when anyone opening the flow directory can see the reading-difficulty figures that decided it.